An app for home brewers stores every web page its assistant looked at in a database table. The developer guessed at the columns, made the page's age mandatory, and now some inserts fail.

The shape to design for is visible in a streamed Messages API response that uses the web search tool. The `web_search_tool_result` block, which holds the search findings, has a `content` array. Every item in it has `"type":"web_search_result"` plus four fields: `title`, `url`, `encrypted_content` and `page_age`. The last one can be `null`, as in this item from a `claude-opus-5-6` stream, where `encrypted_content` is shortened:

```json
{"type":"web_search_result","title":"Weather in New York City in May 2025 (New York) - detailed Weather Forecast for a month","url":"https://world-weather.info/forecast/usa/new_york/may-2025/","encrypted_content":"Ev0DCioIAxgCIiQ3NmU4ZmI4OC1k...","page_age":null}
```

The age column therefore has to accept empty values, while `title` and `url` supply a label and a link for each row.